**Q: Users of our tool want to clear out summaries from old Zoom meetings and webinars. Which classic permission goes with that, and does the admin flavor differ?**

Look at the Zoom Meeting group of classic OAuth scopes. The Zoom plugin's `classic-scopes.md` reference, in the anthropics/knowledge-work-plugins repository, shows two scopes there, and both list a single associated API: Delete a meeting or webinar summary. They differ in their descriptions. `meeting_summary:write` reads "View and manage your meeting summaries", while `meeting_summary:write:admin` reads "View and manage all user meeting summaries". Although both descriptions mention viewing, the delete API is the only one listed under each.